**With the Zoom Video SDK I have to build the whole chat interface myself, don't I? I assumed there's nothing ready-made.**

You don't have to start from nothing. Zoom's `videosdk-zoom-ui-toolkit-web` repository provides a prebuilt video chat UI for the Video SDK. The official sample list in the Zoom plugin (in Anthropic's `knowledge-work-plugins` repository) also names four samples that show this UI Toolkit in different front-end stacks. React is covered by `videosdk-zoom-ui-toolkit-react-sample`, vanilla JavaScript by `videosdk-zoom-ui-toolkit-javascript-sample`, Angular by `videosdk-zoom-ui-toolkit-angular-sample`, and Vue.js by `videosdk-zoom-ui-toolkit-vuejs-sample`. Each of these is an official Zoom repository under `github.com/zoom`.